Leaving out the permission policy on a Claude Managed Agents (beta) toolset gives different results by platform. On the Claude API, agent toolset calls run without a check (`always_allow`) and MCP toolset calls wait for approval (`always_ask`). Another platform assigns `auto`, where the server determines the outcome, to both kinds of toolset, and falls back to `always_ask` where `auto` isn't available. That platform is Amazon Bedrock.